**The 4Ds when the goal is learning**

AI Fluency for Students, a course on Claude Academy, includes a 45-minute lesson called "AI as a learning partner". It has four goals. Students learn to tell apart using AI to do work and using AI to learn, to apply the 4Ds to learning, to create an AI learning partner that enhances learning instead of replacing it, and to build a living learning journal that tracks their growth over time.

The 4Ds are Delegation, Description, Discernment and Diligence. Each has a specific meaning when the student's aim is to learn.

*Delegation* has two parts. The student maintains problem awareness, which here means staying clear about what they are trying to learn, and chooses AI systems designed for education.

*Description* is how the student steers the AI. In a learning context, the student directs it to act as a tutor or coach, not as a source of finished answers.

*Discernment* turns evaluation toward the student's own progress. It calls for an honest judgment: is the student truly learning, or just along for the ride?

*Diligence* covers responsibility for the work. The student follows academic policies and remains able to explain, apply and stand behind everything they submit, even when AI helped.

A single chemistry study session can use all four. The student decides that the aim is to learn to balance equations and picks an AI system designed for education (Delegation). They tell it to coach them through each problem (Description), ask themselves honestly whether they now understand the method (Discernment), and hand in only work that follows their academic policies and that they can explain (Diligence).